An Anthropic access token obtained through Workload Identity Federation can expire sooner than its federation rule allows. If the identity provider's JWT has 600 seconds left at exchange time, the Claude API token lasts at most 1,200 seconds, because doubling the JWT's remaining life sets a cap that ties the token closely to its upstream identity. A floor of 60 seconds always holds. The actual lifetime is whichever is lower: that cap or the rule's `token_lifetime_seconds`, which defaults to 3,600.